After two departments merged, Priya pasted both teams' Claude Code plugin lists into a single catalog. She suspects there are clashes and doesn't want to compare dozens of rows by eye.

`claude plugin validate <path>` checks each entry's `name` in `marketplace.json`. Three cases are Errors:

- A name with spaces gives `Plugin name cannot contain spaces. Use kebab-case (e.g., "my-plugin")`.
- Two entries with the same name give `Duplicate plugin name "x" found in marketplace`.
- A reserved name gives `Plugin name "x" is reserved: it passes as one of Anthropic's own`.

A fourth message looks similar to the third but is only a Warning: `Plugin name "x" reads as one of Anthropic's own`. Both departments shipped an entry called `code-review`, so Priya renames one to `payments-code-review`. She also changes `Release Notes` to `release-notes` and validates again.